Macaly Cloud, a plugin in the Claude marketplace for building and publishing websites and web apps, can start from something a team already has. Its listing says that a spreadsheet or a business process can be turned into a web app that the team uses together. One of the sample requests to Claude shows how to ask for this: "Turn this spreadsheet into a shared app for my team."